**I denied an MCP server's skills and tools in Claude Code, so Claude can't read anything from it anymore, right?**

It still can. Deny rules such as `Skill(mcp__docs__*)` or `mcp__docs` leave normal resource reads allowed. Resources are the content an MCP server exposes for reading, such as text, JSON, or structured data. To block those reads, add this to `deny`:

```text
ReadMcpResourceTool
```

The effect is broad. The rule blocks resource reads on every MCP server, not only on `docs`, and it also blocks the supporting files of MCP skills that you allow. Check whether any skill you rely on needs such files before you add the rule with `/permissions` in the terminal.